The founder of a museum audio-guide startup wants to run the company's exhibit-research agent on its own server instead of the hosted service, and she asks a developer to find out how to get started. The product that fits is self-hosted Claude Managed Agents, and the first step is a conversation rather than code: an organization requests access by contacting its Anthropic account team.

The developer should also check whether the company has been granted access before. Someone who belongs to a Claude Console organization that already has access to self-hosted Claude Managed Agents signs in to the Claude Console at https://platform.claude.com and switches to that organization.